Looking up names for last week only, a museum's reporting script finds most projects but misses one whose ID starts with `claude_proj_`. The exhibition team last chatted in it months ago.

The date window is the cause. For IDs in Usage and Cost Analytics API reports by project and project tag (beta, header `analytics-usage-cost-2026-08-24`) that start with `claude_proj_`, Get Chat Project Usage leaves out projects with no chat activity between `starting_date` and `ending_date`. If the project had chat activity outside that range, a wider range can return its name. The range can start as early as January 1, 2026, so the script can move `starting_date` back that far for its name lookup. The parameters are `startingDate` and `endingDate` in Java and PHP, and `StartingDate` and `EndingDate` in C# and Go. IDs starting with `chan_` need Get Project Usage instead.